`anthropic-java` 3.0.0, published as `com.anthropic:anthropic-java`, is the Java SDK version at which Claude API version `2026-10-21` first applies. Six other artifacts have a 3.0.0 release that goes with it: `anthropic-java-bedrock`, `anthropic-java-vertex`, `anthropic-java-aws`, `anthropic-java-foundry`, `anthropic-java-google-cloud` and `anthropic-java-mcp`. A project that depends on one or more of them raises those to 3.0.0 in the same upgrade as the main artifact.